**My client always calls `initialize` first. In stateless MCP, do I still do that to agree on a version and learn what the server supports?**

No. SEP-2575 ("Make MCP Stateless"), the Model Context Protocol proposal created 2025-06-18, removes the handshake, both `initialize` and `notifications/initialized`. Its two jobs move elsewhere. Version negotiation happens on every request, through `MCP-Protocol-Version` headers and `_meta` fields. Capability discovery, meaning finding out what the server offers, is handled by the `server/discover` RPC. This is a backward-incompatible change that the SEP says requires a new protocol version. The proposal is Final and kept for the historical record, so the current MCP specification and its changelog are the place for authoritative requirements.